**What healthy tunnel client log output looks like on Docker Compose**

Your route names on the `relay authenticated` lines, with no line reading `at capacity`, is the expected log output from the `tunnel-client` service of a Claude Enterprise MCP tunnel on Docker Compose. If the route names are absent or the capacity message shows up, the connection needs troubleshooting. When both expectations are met, the Docker Compose connection check has passed.